# Comparison: Built-in Tools and Visual Tools in the copilot-kit-ag-ui Quickstart

The copilot-kit-ag-ui quickstart, a finance assistant in the anthropics/claude-quickstarts repository, gives its single Claude Managed Agent two kinds of tools. The agent is `financial-assistant` on `claude-fable-5`. Anthropic hosts its loop and its container, and because sessions hold the conversation state server-side, a run carries only the newest user message. Both kinds of tool call reach the browser through `@ag-ui/claude-managed-agents`, the adapter between Managed Agents and the AG-UI protocol.

| | Built-in tools | Visual tools |
| --- | --- | --- |
| Members | bash, files, web search | payoff timeline, growth projection, budget breakdown, scenario comparison |
| Purpose | Pull current rates and run real calculations in the agent's workspace | Generative UI in the chat |
| How the agent gets them | The agent's own toolset | Passed to the adapter as `backendTools` and registered on each session |
| Events to the browser | `TOOL_CALL_*` | `TOOL_CALL_*` |
| Rendering | `ToolActivity`, a compact expandable activity row | An interactive React component mounted inline |

Rendering goes through CopilotKit's `useRenderTool` in both cases. For built-in tool use (web_search, bash, file operations), one wildcard registration in `web/src/viz/renderers.tsx` handles every call. For a visual tool, the adapter also posts the handler's ack back to keep the turn flowing.

The larger difference is where the definitions live. The visual tool contracts exist only in `server/src/vizTools.ts`, and `agents/financial-assistant.md` does not put them on the agent. The adapter adds them to each session as tool overrides that merge with the agent's own toolset, so a change to a visual tool contract never requires re-provisioning.